Halfway through moving a backend from Java to Kotlin, Rafael has files in both languages. He wants Claude Code to spot missing imports in either kind of file as it converts classes, instead of leaving them for his next build.

Two code intelligence plugins cover this, because each plugin connects Claude Code to the language server for one language. Java's plugin is `jdtls-lsp`, and its binary is `jdtls`, from Eclipse JDT.LS. Kotlin's plugin is `kotlin-lsp`, and its binary has the same name, `kotlin-lsp`, available from JetBrains' Homebrew tap.

Rafael installs both binaries first and checks that they are on the `PATH` of his shell. Then, in a terminal session of Claude Code, he enters these commands one after the other:

```
/plugin install jdtls-lsp@claude-plugins-official
/plugin install kotlin-lsp@claude-plugins-official
```

In cloud sessions, Claude Code doesn't start these servers.